**MCP Apps: what they are and how to begin**

An MCP App is an interactive UI application built on the Model Context Protocol (MCP). MCP Apps combine two MCP primitives, tools and resources: the app's server registers a tool and also serves the user interface as a resource. For that reason, a developer is advised to be familiar with both MCP tools and MCP resources before building one.

The software prerequisite is Node.js, version 20 or higher. Experience with the MCP TypeScript SDK is not listed as a requirement, but it makes the server-side patterns of an MCP App easier to understand.

There are two ways to start a project. One is manual setup, in which the developer creates the files and installs the dependencies personally. The other, and the fastest, is to use an AI coding agent that has the MCP Apps skill, named `create-mcp-app`. An agent with Skills support can scaffold a complete MCP App project this way.

A skill is a folder of instructions and resources. The coding agent loads the folder when it is relevant to the work at hand, and its contents teach the agent how to carry out a specialized task, in this case creating MCP Apps. The `create-mcp-app` skill holds three kinds of material: architecture guidance, best practices, and working examples. The agent draws on these when it generates the project.

Manual setup suits developers who are not using an AI coding agent, and those who prefer to understand the setup process step by step.